A developer on a weather-alerts service edits environment files for `ant apply` by hand and keeps switching windows to look up field names. His editor runs the YAML language server, but it has no schema for these files.

YAML resource files for `ant apply` (`ant` CLI 1.30.0 or later) can point the language server at a schema through a comment. For an environment in `environments/cloud.yaml`:

```yaml
# yaml-language-server: $schema=https://platform.claude.com/schemas/ant/beta/environment.json
name: alerts-env
config:
  type: cloud
  networking:
    type: limited
    allow_package_managers: true
```

A memory store uses `memory_store.json` at the same location, as in `memory_stores/alert-notes.yaml`:

```yaml
# yaml-language-server: $schema=https://platform.claude.com/schemas/ant/beta/memory_store.json
name: Alert notes
description: Notes recorded between runs.
```

Both URLs sit under `https://platform.claude.com/schemas/ant/beta/`. The lines after the comment are the request body for creating that Claude API resource.